# Code review: shelf audit with Claude Opus 5.6 and the Python SDK

The submitted function sends a store photo to the Messages API and asks for boxes, a count and a date.

```python
import anthropic

client = anthropic.Anthropic()

def audit(photo_b64):
    return client.messages.create(
        model="claude-opus-5-6",
        max_tokens=1024,
        messages=[
            {
                "role": "user",
                "content": [
                    {
                        "type": "image",
                        "source": {
                            "type": "base64",
                            "media_type": "image/jpeg",
                            "data": photo_b64,
                        },
                    },
                    {
                        "type": "text",
                        "text": "Give a bounding box for each can, the exact count, and the capture date from the file's metadata.",
                    },
                ],
            }
        ],
    )
```

**Boxes may not match the original.** Claude Opus 5.6 returns absolute pixel coordinates relative to the image it processes, which is the image after any resizing. Its limits are a 2,576 px long edge and 4,784 visual tokens (28×28-pixel patches), and a 3840x2160 px photo becomes 2576x1449 px. Pre-resize the photo, or rescale the returned coordinates.

**Nothing guards against resizing.** Marking the image block with `"oversized_image": "error"`, through its `transformations` field, turns a resize into a rejection. That matters in coordinate workflows. Downscaling might also make labels less legible, another reason to pre-resize or crop.

**Locations and counts are estimates.** Localization output is approximate and needs checking before use. Counts are approximate too, most of all with many small objects such as cans. Drop the word "exact" and add verification.

**Inputs are not screened.** Low-quality, rotated or very small images under 200 pixels can produce hallucinations or mistakes.

**The date request cannot work.** Claude neither receives nor parses image metadata. Read the date in application code, and pass it as text if Claude needs it.